**New to this. Once the Claude for Office add-in has fetched config from my bootstrap endpoint, how long does it hang on to it, and can I control that?**

You can, through `bootstrap_expires_at`. The bootstrap endpoint is the HTTPS handler you host that returns per-user JSON to the add-in at startup, and this field in that JSON is an epoch timestamp marking when the config goes stale. Either seconds or milliseconds works, since the unit is auto-detected. The add-in re-fetches before that moment arrives.

The field is optional. Leave it out and the config lives until the taskpane, the Office panel the add-in runs in, reloads. Set it when the response carries short-lived tokens, and skip it when nothing in the response expires.